While clearing a backlog, a developer on a newsroom's headline-drafting tool writes a loop that uploads an answer for every investigation request Anthropic has sent, including some already marked finished. He assumes that a fresh upload will bring those back up for another look.

It won't. In Enterprise Frontier Safeguards, currently in beta, each request is a Safety Case, and a closed Safety Case doesn't reopen. Anthropic ignores any response file written to `review-responses/` after the Safety Case closes.

The loop should first read each Safety Case file under `review-cases/` in the Case bucket and write a response only where `status.type` is `open`, within the 7 calendar days allowed. The verdict needs to be final before upload: Anthropic counts the first valid response that it reads, and that response can't be changed afterward. Until that read happens, the file can still be replaced.